**What an agent update replaces and what it reaches**

The `tools` array (`Tools` in C# and Go) is replaced whole by an agent update in Claude Managed Agents (beta), so the update must contain every entry you intend to keep. Only new sessions pick up the change. Two other resources hold on to older versions. A deployment pins an agent version and has to be pointed at the new one. Another agent that lists the updated agent in the `predefined_agents` list of its `subagents` or `workflows` keeps the version it pinned until that agent is updated as well.